**Q: Here's a strange one. My MCP app renders fine when someone asks about a single item, but the moment they ask for "all of" something, the widget falls over. Same tool, same code. Where should I look?**

Look at the size of the result. The payload-budgeting reference in the `build-mcp-app` skill, from the mcp-server-dev plugin, covers the pattern "Works for one query, breaks for 'all of X'" and names the likely cause: row count × column count crossed the cap. Hosts, the applications that run your tool, limit tool-result text. A narrow query stays under that limit, while a broad one multiplies many rows by many columns until the host replaces your JSON with a file-pointer string that the widget cannot parse.